**Troubleshooting: `401 Authentication failed` from a GitHub Actions WIF exchange**

*Symptom.* A GitHub Actions job uses Workload Identity Federation (WIF) to swap its GitHub OIDC token for a Claude API access token, and the exchange comes back as a `401` `authentication_error` reading `Authentication failed`.

*What the error reveals.* The response is opaque: every denied exchange produces that same status and fixed message, no matter which check rejected it. For comparison, a working exchange returns an `access_token` beginning `sk-ant-oat01-` and an `expires_in` number of seconds.

*Where to look.* Open the authentication history page in the Claude Console at `platform.claude.com/keys/workload-identity?tab=history` and find the attempt. In most cases its entry shows the deny reason.

*Most likely cause.* On the GitHub Actions side, the usual culprit is the token's `sub` claim failing to match the federation rule, the Anthropic resource that decides which runs are trusted. The history entry labels this `match_subject_prefix`. It happens because the end of `sub` changes with the event:

- A branch push produces `repo:<owner>/<repo>:ref:refs/heads/<branch>`.
- A pull-request run produces `repo:<owner>/<repo>:pull_request`.
- An environment-gated deployment produces `repo:<owner>/<repo>:environment:<name>`.

*Fix.* Align `subject_prefix` with the event you intend to trust. For a deploy job in the `production` environment, match `subject_prefix: "repo:your-org/your-repo:environment:production"` and gate that environment with required reviewers in GitHub.

*Fix to avoid.* Widening the rule to `repo:your-org/*` alone admits every repository in the organization and, lacking a `ref` constraint, also `pull_request` runs from forks. Anyone able to open a pull request against a matching repository could get a federated Anthropic token.